Typing an eight-digit date is optional when requesting Claude Haiku 4.5 on the Claude API, because a convenience name stands in for the full ID and resolves to it:

```
claude-haiku-4-5  ->  claude-haiku-4-5-20251001
```

The target on the right is the pinned snapshot, the dated ID of the model. The shorter string on the left, `claude-haiku-4-5`, is the Claude API alias. How aliases and snapshots work in general is explained on the Model IDs and versioning page.